**Detach from matter, commercial-legal plugin. How?**

Use `/commercial-legal:matter-workspace none`. It is one of the subcommands of the matter-workspace skill in the commercial-legal plugin, published in the GitHub repository anthropics/claude-for-legal. The plugin tracks the current matter (one client's or engagement's workspace) on the `Active matter:` line of the practice-level CLAUDE.md file. The `none` subcommand sets the value on that line to:

```
none — practice-level context only
```

The skill confirms the change with you. From then on you are detached from any active matter and work at practice level only.